**`anthropic-version` and `anthropic-beta` on Get Service Account Workspace Member**

`anthropic-version` and `anthropic-beta` are the two optional headers accepted by Get Service Account Workspace Member, the beta Claude API endpoint for reading a service account's workspace membership. `anthropic-version` is a string, and `anthropic-beta` is an array of AnthropicBeta values. In a curl request the version header looks like this:

```bash
-H 'anthropic-version: 2026-10-21'
```

Authentication is a separate matter and is required: the call needs an OAuth access token with the `org:admin` scope.